# Worked example: P1 incidents through a forward proxy

An agent wants `incident.created` events with `{ "severity": "P1" }` from a remote server that supports the MCP Events extension (SEP-3415, created 2026-10-05, status Final). A webhook callback URL need not point at the client, so the team uses a common deployment: a forward proxy receives the POSTs and serves the events to clients by poll or push.

**Subscribing.** The client calls `events/subscribe` with the callback `https://proxy.example.com/hooks/client123`. The server returns the handle `sub_a3f1c8e2b0d49f7e` and a `refreshBefore` expiry time.

**An incident fires.** The server POSTs `{eventId, name, timestamp, data, cursor}` with a Standard Webhooks signature, and the proxy replies 200 OK. The proxy routes on the `X-MCP-Subscription-Id` header, which holds the handle on every POST. The server computes that handle from `(principal, delivery.url, name, arguments)`, so refreshes and restarts leave it unchanged. The client never invents or transmits it.

**A quiet period.** Before `refreshBefore`, the client repeats `events/subscribe`. The key already exists in its scope, so the server resets the lifetime and updates mutable fields in place. The response includes a cursor watermark covering only acknowledged or abandoned events. Persisting it skips nothing and keeps the client's position from aging out of the upstream's retention window. An event type without replay would return `null`.

**A missed refresh.** The subscription expires. The next identical call creates a fresh subscription from the supplied cursor.

**Teardown.** The client either stops refreshing or calls `events/unsubscribe` with these params:

```json
{
  "name": "incident.created",
  "arguments": { "severity": "P1" },
  "delivery": { "url": "https://proxy.example.com/hooks/client123" }
}
```